Two poster designs that Chen, an events organizer, made in the spring didn't show up after he loaded his zip file on a new computer. The final screen of the import named them under **Artifacts not imported yet**.

In Claude Desktop on third-party (3P), that list means the sessions in which those designs and decks were made weren't imported. The fix uses the file Chen already has. He goes to **Settings > Import & export**, clicks **Import…** and **Choose file…**, and selects the same zip file. Where the import asks how far back to include sessions, he includes the spring sessions in which he made the posters.

A design made in a session that was left out of the export itself stays behind on the old device. Designs and slide decks also need Claude Desktop 18.19841.0 or later on both devices.